# Practice set: name the compliance activity type

Each scenario corresponds to one value that the Compliance API endpoint `GET /v1/compliance/activities` accepts in `activity_types[]`. Answers follow each item.

**1. An administrator lets a plugin version through although its security scan returned a verdict against it.**
The type is `claude_plugin_security_scan_override_updated`. If the allowance is later withdrawn, the same type appears. The scan's verdict itself was logged as `claude_plugin_security_scan_completed`.

**2. An accepted library submission is published into a plugin.**
This changes the plugin's served version, so it is `claude_plugin_served_version_updated`.

**3. The organization's settings are updated.**
The feed shows `claude_organization_settings_updated`.

**4. Someone defines a new tag key for Claude projects, for instance a cost code.**
That is `claude_project_tag_key_created`.

**5. A value archived from that key's list of accepted values is put back.**
Use `claude_project_tag_key_values_updated`, which also covers adding values and archiving them.

**6. The configuration of a sync source feeding a Claude project's knowledge base is edited.**
The answer is `claude_project_sync_source_updated`. Connecting the source produced `claude_project_sync_source_created`, and disconnecting it would produce `claude_project_sync_source_deleted`.

**7. One request should return scan verdicts, overrides and settings updates together.**

```http
GET /v1/compliance/activities?activity_types[]=claude_plugin_security_scan_completed&activity_types[]=claude_plugin_security_scan_override_updated&activity_types[]=claude_organization_settings_updated
```